# How to troubleshoot Zoom Team Chat messages with the Zoom plugin's guide

The Zoom plugin is a partner-built Claude plugin for planning, building and debugging Zoom integrations, kept in Anthropic's `knowledge-work-plugins` repository on GitHub. Its team-chat skill carries a troubleshooting page titled "Message Issues", stored at `partner-built/zoom-plugin/skills/team-chat/troubleshooting/message-issues.md`. The page deals with two failures: a message that does not send, and a card that does not render. Start by deciding which of the two you are facing, then follow the matching steps.

## If messages are not sending

The guide's check is to confirm that you are using the correct API, because the two APIs it names take different credentials.

1. Identify which API your integration calls: the Team Chat API or the Chatbot API.
2. For the Team Chat API, confirm that the request uses a user OAuth token.
3. For the Chatbot API, confirm that the request uses a bot token together with a `robot_jid`. The guide lists both items for this API.

## If a card is not rendering

Here the guide turns to the card JSON payload, meaning the JSON that describes the card.

1. Validate the payload against known-good examples, that is, card JSON already known to work.
2. Simplify the card to a minimal version.
3. Add components back incrementally rather than all at once.

The guide words these last steps as a single instruction: "Simplify to a minimal card and add components incrementally."